**I only tacked one sentence onto my system prompt. Why did the whole conversation miss the cache?**

The top-level `system` field sits near the start of the prefix that Claude prompt caching hashes, ahead of `messages`. Even one appended sentence yields a different hash, so the request misses for the system prompt and every cached message following it.

Put the new instruction at the end of the history instead, as a mid-conversation system message on the Messages API:

```json
{ "role": "system", "content": "From now on, write all SQL as parameterized queries." }
```

Nothing before it changes, the existing cache entry continues to match, and only this message counts as fresh input. The feature is stable on supported models such as `claude-opus-5-6` and `claude-sonnet-5-6`. On an unsupported model, migrate or use the top-level field.